How long does a new team member take to get a first pull request merged? PR history answers that, and the figure works as a lagging indicator. An earlier, leading signal is the frequency with which Claude repeats an error that its written instructions should have prevented, with edits to those instructions followed in Git history. Teams using Claude Code apply this pair of measures to CLAUDE.md, the context file Claude reads as each session begins.